**Q: I keep seeing "perceived latency" in discussions of shopping agents. Am I right that it's about when the user first sees something happen, not the total time?**

That's right. "A guide to the anatomy of effective commerce agents," published by Anthropic on September 2, 2026, defines perceived latency as the time a user feels until the screen does something. The guide treats it as a separate front from end-to-end latency, and it advises working on both.

Perceived latency is especially critical in consumer-facing use cases, according to the guide, because any transaction friction there affects checkout rates and revenue.